`srt-proxy`, the standalone HTTP proxy in Anthropic's Sandbox Runtime, forwards a request only when a separate process called the decider allows it. Two size limits apply to such requests. A request head may be at most 2 MiB. When the decider asks to see a request body with `need_body`, the body it sees is limited to the `max` it requested, and `max` itself can be no larger than 32 MiB.